**Q: Latency matters more to us than the bill. Is there a way to simply pay for quicker output from Claude?**

Fast mode on the Claude Platform does that. Set `speed: "fast"` on a request to Claude Fable 5.2 or Claude Opus 5.5, and you get up to 2.5x higher output tokens per second. The price is twice the standard token prices.

One detail affects multi-turn work: switching speed in the middle of a conversation misses the prompt cache. If you use prompt caching, pick the speed at the start of the conversation and keep it.

Fast mode buys speed with money. The other route, telling an agent that time matters and showing it the elapsed time, aims to cut both time and cost but can lower the score.